A Daffy member who wants to ask Claude about their fund signs in with the login they normally use, because all activity goes through the Daffy account they already have. As for whether asking alters anything, the Claude marketplace listing says that questions which are read-only never make a change. Both points come from the listing for Daffy MCP, the plugin that connects Claude to Daffy, a donor-advised fund.